**Repository tour: an eval that looks like the rest of the codebase**

Consider a translation service that calls Claude and is tested entirely with pytest. Its maintainers ran `/claude-api build-eval`, the eval-building command of the `claude-api` skill, and a newcomer is now reading what it left behind.

*First stop: the input examples.* These are the passages that the service will be asked to translate during a run. A set of inputs is the first of the three parts of any eval for a Claude-powered application.

*Second stop: the runner.* The second part is a way to run the app against each input. Here it is a pytest suite, because that is how this codebase was already structured. In most projects the runner is a plain Python script, and a CLI or anything else that fits the stack is also acceptable. The workflow imposes no framework. It reads the existing structure and fits the eval into it.

*Third stop: the grader.* The third part is a way to grade each output, so that every translation produced in a run receives a grade.

*Last stop: `report.html`.* When results came in, the maintainers got a one-line headline and the path to this file. The workflow prefers that to pasting cases, prompts or per-case scores into the chat, and it names one or two cases directly only when there is a reason to look at them first.

The newcomer finds no essay on evaluation methodology. The command's goal is an eval that runs, that its users trust, and that could be used to make deploy decisions.